**Questions from a team starting to measure Claude Code in the Claude Console**

*What will the Console's Claude Code dashboard show us as API customers?*
It reports Lines of code accepted, Suggestion accept rate, daily Active users and Sessions, and Spend, which is daily API cost in dollars.

*Can finance treat Spend as the bill?*
No. The dashboard's spend figures are estimates for analytics, so use the Cost page for actual costs.

*Does Lines of code accepted fall when we delete code that Claude Code wrote?*
It doesn't. The metric sums lines added or removed by the Edit and Write tools in accepted edits. Later deletions leave it unchanged, and rejected suggestions never enter it.

*Our hook approves edits automatically. Does that affect the accept rate?*
Yes. Suggestion accept rate is the share of Edit, Write and NotebookEdit permission decisions that were approvals, and approvals from a hook, a rule or a permission mode are included.

*Why does the team insights table say "No team members found"?*
**Allow Claude Code metrics logging** may be off, which can also leave the Claude Code Analytics API with no records. Have an Admin or Owner check the Console page titled **Data privacy** or **Data controls**, enable the setting, and give reporting two days to begin. Organizations on Zero Data Retention should first check how metrics logging affects it.

*The setting is on and there is still no data. What next?*
Look for `DISABLE_TELEMETRY`, `DO_NOT_TRACK` and `CLAUDE_CODE_DISABLE_NONESSENTIAL_TRAFFIC` in managed settings and in developers' environments and settings files. These telemetry opt-outs stop a session from reporting usage, so unset them for sessions that should report.